**Do I have to restart my Agent SDK session to loosen permissions? I'd like to start strict and allow edits once I've seen Claude's approach.**

No restart is needed. The Claude Agent SDK lets you change the permission mode in the middle of a streaming session, and the new mode applies immediately. In Python, call `set_permission_mode()` on a `ClaudeSDKClient`:

```python
async with ClaudeSDKClient(
    options=ClaudeAgentOptions(permission_mode="default")
) as client:
    await client.query("Help me refactor this code")
    await client.set_permission_mode("acceptEdits")
```

In TypeScript, call `setPermissionMode()` on the object that `query()` returns:

```typescript
const q = query({
  prompt: "Help me refactor this code",
  options: { permissionMode: "default" }
});

await q.setPermissionMode("acceptEdits");
```

Both examples start in `default` and move to `acceptEdits`, which auto-approves file edits inside your working directories. In your app, make that call after you review Claude's initial approach.